**How many repos can I include in a first Claude Security scan? Some of ours aren't on GitHub.**

Up to eight per project, and they don't all have to live on GitHub. In Claude Security (in beta for Enterprise plans), the thorough baseline pass is called a Deep Scan. You create a project and connect as many as eight repositories from GitHub or other Git providers. Claude then does three things: it reads the code, writes a threat model for the project, and runs a deep baseline scan. The threat model matters beyond that scan, because Claude uses it to decide what to flag and how to rate each finding.